# Tool runner or manual loop: choosing how to drive a computer toolset

A computer toolset driver in the Anthropic TypeScript SDK is your subclass of `BetaAbstractComputerToolset20260801`, which serves the `computer_toolset_20260801` desktop tools. An instance of it (`desktop` below) can be used in two ways, both under the SDK's beta namespace.

**Choose the tool runner when you want the SDK to run the loop.** Pass `tools: [desktop]` to `new Anthropic().beta.messages.toolRunner(...)` along with `model`, `max_tokens` and `messages`, then iterate with `for await (const message of runner)`. The runner executes a turn's computer actions in sequence and halts them at the first failure or refusal, while the turn's other tools still run. It never closes the desktop, so wrap the run in `try` and call `await desktop.close()` in `finally`.

**Choose a manual loop when your code makes each request itself.** Put `desktop.toJSON()` in the `tools` of `client.beta.messages.create()`. In the reply, pick out the `tool_use` blocks whose `toolset_name` equals `desktop.toolsetName` and answer each with `desktop.toolResult(toolUse)`. Two duties now fall to you:

- A refusal or failure arrives as an `is_error` result, and your loop must not run the turn's later computer actions.
- Every `tool_use` that you skip still needs a result of its own.

```ts
const content = 'Not executed: an earlier computer action in this turn failed.';
const results: Anthropic.Beta.BetaToolResultBlockParam[] = [];
for (const use of message.content) {
  if (use.type !== 'tool_use' || use.toolset_name !== desktop.toolsetName) continue;
  const { id: tool_use_id, toolset_name } = use;
  if (!results[results.length - 1]?.is_error) results.push(await desktop.toolResult(use));
  else results.push({ type: 'tool_result', tool_use_id, toolset_name, is_error: true, content });
}
```

Here `message` is the reply. Since each skipped result is itself marked `is_error: true`, the check on the last result keeps skipping through the rest of the turn.